Access Transparency, the Compliance API record of Anthropic personnel's access to your data, has specific triggers for platforms offering Enterprise Frontier Safeguards (EFS) on Claude Platform, Claude Platform on AWS, and Claude Models on Google Cloud (Anthropic managed). It turns on for a new or existing workspace when you turn on EFS, turn off Anthropic Human Review, or attach a bucket or a customer-managed key. Registering a bucket alone isn't a trigger. While Human Review is on, Anthropic can refuse either attachment.